**Q: How do I sign in to a store with the StoreConnect Agent Skills plugin and check that I'm on the right one?**

Run this slash command from the StoreConnect Agent Skills plugin for Claude:

```
/sc-auth
```

It signs in to one store and then confirms three things: the store, the environment and the signed-in identity. The plugin's own wording is "Sign in to one store now and confirm the store, environment, and signed-in identity." Platform rules and tool-selection rules are handled separately. For those, the command's description says to load the `storeconnect-platform` skill.